Every morning a scheduled export for a payroll question bot fetches the previous 24 hours of Anthropic's staff-access events. During a spot check, the developer finds an event in the feed that no export ever captured.

The lookback is too short. Access Transparency events, which record human access by Anthropic personnel, appear in the Compliance API Activity Feed within 2 business days of the access. They are not a real-time signal, so scheduled exports and SIEM (security monitoring) alerts need a lookback window that matches that delay.

An event can also become visible up to 2 business days after its `created_at` time. A job that polls by `created_at` window should overlap consecutive windows by at least 2 business days for both `anthropic_access` and `cmek_preserve` events, so that late-indexed records are not dropped.